Picking the wrong key for a Claude workspace is a mistake that can't be corrected in that workspace. There is no way to detach the key, put another in its place, or revert to running without one, and a Claude Enterprise organization is limited in the same way once its key is added. This follows from how customer-managed encryption keys (CMEK) work: the step that takes a key from the Not attached state to In use, called attaching, goes in one direction only.